**Questions and answers: jurisdiction and purpose in worker classification**

*About the worker-classification skill in the employment-legal plugin of Anthropic's claude-for-legal repository*

**Can one worker get two different answers?**
Yes. A "purpose" is the legal matter a test governs, such as federal tax or state wage/hour. The skill's own illustration is an arrangement defensible as independent contracting for federal tax that fails a state wage/hour test. When results diverge this way, Claude is instructed to say so explicitly and to name the purpose and jurisdiction that control.

**Does an analysis carry over if the worker moves to another state?**
Not necessarily. The skill's jurisdiction assumption holds that rules differ materially across states and countries, and that the test for federal payroll tax is often not the test for state wage/hour. The analysis may not apply as written if the work happens in a jurisdiction it did not cover or if a new purpose is added later.

**Where does the output show what was covered?**
At the top. The "Worker Classification Analysis" sits beneath a role-dependent work-product header and opens with the proposed arrangement, jurisdiction, purposes and tests applied. Six sections follow: Bottom line, Classification, Test results, Gap analysis, Escalation and Next steps. Bottom line gives one of three positions (proceed, fix something first, or stop) and a one-sentence reason.

**Which jurisdiction-specific citations deserve the first check?**
When citations come from training knowledge rather than a research connector, the skill lists the pinpoints most prone to fabrication. They are codifications of the ABC test, state carve-out subsections such as California Labor Code §§ 2775/2776/2783, the number of elements in B2B exemptions, and the selection of a test for a specific purpose.